**Questions and Answers: The Limits Placed on Claude During RFQ Intake**

These answers concern the `customer-inquiry-intake` skill in Anthropic's Claude for Manufacturing plugin, which reads a customer's request for quotation (RFQ) and returns a bid/no-bid recommendation to the plant's estimator.

**If an RFQ gives two values for one requirement, does Claude pick the safer one?**
No. The skill's instruction is: "Never silently resolve an ambiguity — not to the later value, not to the stricter one."

**Can Claude turn a job down?**
It can only recommend, with its reasoning shown. The skill tells it never to decide, because two things are outside its knowledge: the relationship with the customer, and any strategic reason for taking a marginal job.

**What happens when the plant plainly cannot make the part?**
A hard disqualifier, meaning the wrong process entirely, a part outside the size envelope, or a certification the plant lacks, leads Claude to return a no-bid recommendation with the specific reason. This happens before any questions go to the customer.

**Does that close the inquiry?**
It does not. The stop applies to the automated sequence alone. The inquiry remains open, and the estimator is free to override the recommendation and proceed.

**Will Claude estimate hours or cost at this stage?**
No. The skill ends at its registers of missing and ambiguous items, the drafted questions and the recommendation. It cites the actual-cost evidence behind its score as work order, date and outcome, and nothing more. Machine hours, setup or cycle times, per-operation work content, comparables analysis and costing are the job of the `quote-build` skill after the checkpoint called Gate 3. Hours written at intake would create a second, unlabelled estimate of the same job.